**Q: My Claude skill isn't getting picked up, so I've been adding more detail to the body of the instructions. That should make Claude call it more often, right?**

No, the instructions are the wrong place to fix that. According to Anthropic's November 19, 2025 guide to creating Skills, a skill has three core components: a name (a clear identifier), a description (when to activate) and instructions (how to execute). The name and description are the only parts of the SKILL.md file that influence triggering, which means Claude's ability to call the skill for specialized knowledge or workflows. The instructions cover how the work is carried out. If your skill isn't being called, revise the name and description instead.